**Q: Since Zoom's `user:write` says "view and manage", I assume it's a superset of `user:read` and I can skip the read scope. Safe?**

Not entirely. According to the classic OAuth scopes reference in the Zoom plugin for Claude (anthropics/knowledge-work-plugins), `user:write` and `user:write:admin` do include many read APIs, such as Get a user, List users, Get user settings, Get user permissions, Get user summary and Get a user's token.

Three APIs are missing from both write lists: Get a user presence status, Get meeting summary templates and Get Meeting Template detail. They appear under `user:read` and `user:read:admin`. Presence is the easy one to trip over, because the write scopes list Update a user's presence status but not the call that gets it.